The `prompts/` directory of the Claude Code Migration Kit holds eight paste-ready prompts. The sequence opens with 00-feasibility and 00b-judge-setup and ends with 06-post-parity. The kit's directory listing describes it this way:

```
prompts/         eight paste-ready prompts (00-feasibility, 00b-judge-setup → 06-post-parity)
```

A migration begins by pasting `prompts/00-feasibility.md`, with its placeholders filled, into Claude Code in the repository being migrated.